**Avoiding `TimeoutError` on long-running tools**

*We run slow backend jobs as tools that Claude calls from code, and we keep seeing timeouts in `stderr`. What should we change on our side?*

Two measures help with programmatic tool calling on the Claude API, the feature in which Claude's code in a code execution container (version `code_execution_20260120` or later) calls your tools. A pending call raises `TimeoutError` when your result hasn't arrived within about 4 minutes, so the goal is to reply before then.

First, implement timeouts for your own tool execution, so that a stuck job doesn't hold up your reply. Second, consider splitting long operations into smaller chunks, so that each call has less work to finish.